A librarian's assistant, Hana, is setting up an agent that gathers reading lists. It already opens only links that have come up during the conversation, and she would like to tighten that further by choosing where those links may come from.

The Claude Managed Agents beta API provides `BetaManagedAgentsWebFetchURLSourcesParams`, which sets which sources contribute URLs the web_fetch tool may fetch. It applies when web_fetch is limited to URLs the conversation has already shown the model. A URL can have been shown in a user message, in a custom tool's result, or in an earlier web_search or web_fetch result. The object has three keys, and each key narrows one of those sources. Every key defaults to "all", so Hana changes only the source she wants to restrict, and the keys she leaves alone keep that default.